# Recipe: split a Claude Enterprise roster into members a script can and cannot change (Python SDK)

Before automating role changes or removals in a Claude Enterprise (claude.ai) organization, find out which members the Admin API is allowed to touch. Listing members takes an Enterprise Admin API key with the `read:members` scope.

```python
import anthropic

client = anthropic.Anthropic()

ADMINISTRATIVE = {"owner", "membership_admin", "primary_owner"}

users = client.organization.users.list(limit=20)

for user in users:
    where = "claude.ai settings" if user.role in ADMINISTRATIVE else "Admin API"
    print(f"{user.id}: {user.email} ({user.role}) -> {where}")
```

The output starts with the most recently added member. It does not stop at 20 lines: the `for` loop makes the SDK request further pages, so `limit=20` only decides how many members arrive per page. Each member record also carries `name` and `added_at`.

A single comparison on `role` is enough, since a member has one organization role and never several. The five values fall into two sets.

Assignable through the API, when creating an invite or updating a role:

- `user`, a standard member
- `managed`, a member whose permissions come from the custom roles attached to their groups

Administrative:

- `owner`, an organization owner
- `membership_admin`, someone who can manage the organization's members
- `primary_owner`, which appears on exactly one line of the output

Administrative roles are handed out in claude.ai organization settings. The API cannot grant them, and it cannot modify or remove a member who holds one, so later steps of a script should skip those lines. One further exception covers everyone: if the identity provider manages roles through advanced SSO or advanced SCIM provisioning, role updates return 400.